A game developer named Jun notices that his project directory has grown. He has been running isolated sessions in the Claude Desktop Code tab, and he wants the extra project copies kept on a larger drive.

Those copies are Git worktrees, the isolated copies of a Git repository that a session gets when **Worktree** is turned on. Claude Desktop stores them in `<project-root>/.claude/worktrees/` by default, which places them inside the project.

A custom directory is set in a different place for each session type:

- **Local sessions**: set **Worktree location** in **Settings > Code** or **Settings > Claude Code**.
- **SSH sessions**: set **Worktree folder** on the SSH connection.

Jun works on his own machine, so he changes **Worktree location**. A teammate who connects to a remote machine over SSH would edit **Worktree folder** on that connection instead.